A Security posture attestation in claude.ai stays stored after it ends. Whether the attestation on a security control reaches its end date or ends automatically, Anthropic keeps both its fields (details such as the control and value) and its comment (the saved written answer). The passing of the organization's custom conversation retention period has the same result: the fields and the comment are both kept.